**I assumed that archiving an EFS workspace and deleting the customer's user profile would let me clear out their key record at Anthropic. Is that how cleanup works?**

It isn't. With Enterprise Frontier Safeguards (EFS) on Claude Platform, attaching a customer's encryption key to their linked workspace is permanent. Anthropic's record of the key can't be deleted, and that remains true after you archive the workspace and delete the user profile.

Since the attach can't be reversed, do your checks beforehand. Anthropic doesn't check who owns the key, so confirm that the AWS account, Google Cloud project, or Azure tenant belongs to the customer before you add the key and use it for their workspace.